**Q: My understanding is that once I create a channel-level scope for @Claude, it replaces everything from the workspace and org levels. Is that how it works?**

That is mistaken. Inheritance between @Claude agent scopes, the configuration overlays bound to a Slack workspace or channel, is per-field and not all-or-nothing. According to the `config-guide` skill of the claude-tag-troubleshoot plugin, each field combines along the channel → workspace → org chain in its own way. Custom instructions are concatenated. Skills and plugins form a union. Default GitHub repos, default environment and default model are first-non-empty, meaning the most specific scope that sets a value supplies it. Identity profiles are resolved separately as an additive union. Memory is never inherited. A single channel scope can thus override the model while still receiving its parents' skills and instructions.